Splitting a job among several agents is worthwhile when the pieces are large and truly independent, and it multiplies both cost and time when the pieces are small. The distinction matters on Claude Opus 5, which is quicker than earlier models to hand work to other agents, known as subagents. If the harness running the model allows subagent spawning, the developer should either describe the situations that justify delegation or set deterministic caps, which are fixed limits on the number of agents that can be launched.